**Same command, different `ant` versions, different winner**

A laptop and a CI runner with different releases of Anthropic's `ant` CLI may resolve one command differently if an object is defined twice, once on stdin and once in flags. Top-level scalars and arrays have a fixed rule, under which the flag wins. Objects have no such guarantee, because the outcome can vary by version. Choose the body or the flags for each object field, such as `model` on the beta command `beta:agents create`.

```sh
# agent.yaml sets model, so no --model flag is passed
ant beta:agents create < agent.yaml
```